An automation engineer launches Claude Code many times with a custom system prompt. Most of the text is the same every run, a small part changes, and he wants the stable part cached. Claude Code 2.1.275 improved prompt caching for a `--system-prompt` value that contains a special marker line:

```
__SYSTEM_PROMPT_DYNAMIC_BOUNDARY__
```

The text above that line is now cached globally. The SDK's array form of the system prompt was already cached this way, and version 2.1.275 brought the `--system-prompt` form into line with it. To use it, the engineer writes the unchanging instructions first, puts the marker on its own line, and places the per-run details after it, since it is the text above the boundary that gets global caching.